**I looked through the settings file next to `workflows.max_agents_per_run` for a CPU or RAM option and can't see where sizing goes. We run self-hosted Claude Managed Agents on Kubernetes.**

You're in the wrong file. On Kubernetes, CPU and memory for the server are set in the server values file, under `server.resources`. Two keys matter: `requests.cpu` and `limits.memory`.

Set them when your dynamic workflow runs (beta; background scripts that an agent writes to start many agents) often come close to 128 workflow agents at once, the per-server number with the default `scheduler.max_concurrent_turns`. In that case, `requests.cpu` should give each server 4 vCPUs and `limits.memory` should give it 8 GiB, with 1 GiB more if you use the Files API. The `workflows.max_agents_per_run` setting does a different job: it limits how many agents each new run can start.